**"Let Claude Science run code on this computer" as an SSH fix**

**Let Claude Science run code on this computer** is a switch in the Claude desktop app, found under **Your computer** in **Science** in the sidebar. It also serves as a troubleshooting step for machines connected over SSH. When Claude can't run Claude Science code on an SSH-connected machine, update the app first. Turn this switch on only if the update doesn't solve it. Despite the setting's name, the code still runs on the machine you connected over SSH.